Yusuf has been handed a CSV of Claude usage with the header row missing. Four columns hold long identifiers, and he needs to work out which one shows the person, the key, the automated account and the workspace.

The file was exported from Get Messages Usage Report, an endpoint of the legacy Usage and Cost API. Anthropic's example response shows a distinct prefix for each ID:

```json
"account_id": "user_01WxYzAbCdEfGhJkMnPqRsTu",
"api_key_id": "apikey_01BcDeFgHjKmNpQrStUvWxYz",
"service_account_id": "svac_01Hk3R9TWxq7CfQak00OiVw4",
"workspace_id": "wrkspc_01AbCdEfGhJkLmNpQrStUvWx"
```

Going by that example, `user_` marks `account_id`, `apikey_` marks `api_key_id`, `svac_` marks `service_account_id` and `wrkspc_` marks `workspace_id`. An unfamiliar service account ID can belong to an Anthropic-managed account, such as one that runs Claude Managed Agents sessions, which the Service Accounts endpoints do not return. New integrations should use `GET /v1/organizations/analytics/usage`.